**I'm new to this and really don't want yet another login to remember. Am I right that I can use Checkatrade in Claude without signing up for anything?**

You are right. The Checkatrade plugin for Claude needs no account, sign-up or login, according to its marketplace listing. It asks for two things. The first is a valid UK postcode. The second is a description of what needs doing, written in plain English, such as a dripping tap or no hot water. With those two pieces of information, Claude can return ranked local tradespeople.